**Q: Remote Control vs. cloud sessions in Claude Code. Same thing?**

They differ in where the session runs. A cloud session runs on cloud infrastructure. A Remote Control session runs directly on your own machine and works with your local filesystem, while claude.ai/code or the Claude app for iOS or Android acts as the remote view of it. Choose Remote Control when you want to reach the files and setup on your computer from another device. Keep in mind that, because the session lives on your machine, the computer must remain on and the `claude` process must keep running.